Olumide's four-person agency loses hours waiting for someone to glance at routine fixes. He wants clean changes to go through with only their author, and everything else to get a second pair of eyes.

Claude Approvals, a check on GitHub pull requests that reports who still has to approve, has a starter policy for this, called "Let Claude approve when Code Review passes". Once Olumide enforces it, a pull request that passes Claude's review usually needs only its author. Changes under `.claude/` are the exception, since they take two people. Other pull requests usually need one person besides the author.

These results begin only at enforcement. The starter policy opens in observe mode, where the check shows what the policy would decide and Claude doesn't approve. Olumide should also budget for it, because the policy can start a billed Code Review at each push.